When a community skill goes wrong after installation, Anthropic's Legal Builder Hub plugin (`claude-for-legal` repository) offers two responses. To silence it but keep its files for later re-enabling, use `/legal-builder-hub:disable [skill]`. To delete it completely, use `/legal-builder-hub:uninstall [skill]`. First-party plugin skills are off-limits to both commands, which are restricted to community skills the hub installed. Each draws on the detailed workflows for uninstalling, disabling and re-enabling held in a reference skill named `skill-manager`.